campaign-performance-analyzer is the skill in the Enginy plugin for Claude that finds where a campaign loses prospects. Working from Enginy campaign data, it compares engagement and replies across the steps of a campaign, identifies the weakest point, and helps choose what to test next. This description comes from the plugin's Claude marketplace listing.